**Two parts behind Claude's link to app.fysigo.com**

Connecting Claude to `app.fysigo.com` is the job of a connector called Fysigo, one of two items that ship together. Alongside it comes a component called `fysigo-mcp`. The pair makes up the contents of the Fysigo plugin in the Claude marketplace, a plugin limited to users aged 18 and over that lets them manage a Fysigo coaching practice from Claude.